An author publishing Agent Skills from an MCP server does not have to calculate digests and sizes by hand, copy `SKILL.md` frontmatter into resource metadata, or write handlers for `resources/read` and `skills/get`, provided the SDK follows the recommended pattern. Such an SDK also issues a warning if a registered skill goes over the extension's limits. Answering `skills/list` is conditional: the SDK does it when the set of skills is bounded. This division of labor is the server-side SDK guidance of SEP-2640, the Model Context Protocol Skills Extension proposal (created 2026-04-23), and it is non-normative.